Owen runs infrastructure for a small consultancy and is packaging a compiled Zoom note-taking bot into a container image. He has the vendor libraries, the program and a sound setup script, and asks where each should go and what should start first.

The Dockerfile in the Linux transcription bot guide of the Zoom plugin (partner-built/zoom-plugin in anthropics/knowledge-work-plugins) lays this out. It copies `zoom_meeting_sdk/` to `/app/lib/`, copies the `transcription_bot` binary and `setup-pulseaudio.sh` to `/app/`, and makes the script executable with `chmod +x`. Its CMD runs `setup-pulseaudio.sh` before `transcription_bot`.

```dockerfile
# Copy SDK and app
COPY zoom_meeting_sdk/ /app/lib/
COPY transcription_bot /app/

# Setup PulseAudio virtual devices
COPY setup-pulseaudio.sh /app/
RUN chmod +x /app/setup-pulseaudio.sh

CMD ["/app/setup-pulseaudio.sh && /app/transcription_bot"]
```

The script that comes first starts the PulseAudio daemon and creates a virtual speaker and a virtual microphone for headless operation.